Two versions of the Enterprise Frontier Safeguards (EFS) storage template for Amazon S3 exist, and only one of them works. The Claude Console hands out the deployable file for a customer-held bucket. Anthropic's documentation prints the other purely for review, with `o-xxxxxxxxxx` substituted for Anthropic's AWS organization ID, so it must never be deployed. The read-only version, which defines seven IAM roles in CloudFormation, is shown under the name `customer-bucket-setup.yaml`.